**`type: "json_schema"` across the Claude Ruby, PHP and Rust SDKs**

`type: "json_schema"` is a key in the format setting of a structured outputs request, where a raw JSON schema constrains Claude's response. The Ruby SDK's format hash spells it out next to `schema`. The PHP call `JSONOutputFormat::with(schema: ...)` and the Rust call `JsonOutputFormat::new(...)` receive the schema alone, with no such type argument. In the snippets, `schema` stands for the JSON schema.

```ruby
output_config: { format: { type: "json_schema", schema: schema } }
```

```php
outputConfig: OutputConfig::with(format: JSONOutputFormat::with(schema: $schema)),
```

```rust
let format = JsonOutputFormat::new(schema);
```